**Q: I'm new to this. How should I write my message if I want Claude to figure out what I'm misunderstanding and make me a workbook?**

Include three things in your prompt to Claude Opus 5.5. First, name the exact step where you get lost, such as "when someone explains why a 99% accurate test doesn't mean a 99% chance you're sick, I lose the thread halfway through." Second, state what a good explanation would enable you to do afterward, for instance: "A good explanation is one I could redo with different numbers on my own." Third, attach the data that Claude should build the workbook from. Claude Academy's example on Bayesian reasoning attaches a hiring pipeline export running from applications through 12-month retention.